**Which Claude models can any Amazon Bedrock customer use?**

*New to Bedrock here. Is there one approval rule that covers all the Claude models, or does it vary?*

It varies, because Amazon Bedrock decides the access criteria model by model. For Claude in Amazon Bedrock (the Messages API on the `bedrock-mantle` endpoint), six models are open to every Amazon Bedrock customer:

- Claude Fable 5.1
- Claude Fable 5
- Claude Opus 4.8
- Claude Sonnet 5
- Claude Opus 4.7
- Claude Haiku 4.5

For a Claude model outside that list, look up its criteria on the Amazon Bedrock model access page in the AWS console, at `https://console.aws.amazon.com/bedrock/home#/modelaccess`.